"Risk Minimization Strategies" is a part of protocol Section 2.3 in the clinical-trial-protocol skill from Anthropic's anthropics/healthcare repository. The skill lists six ways a protocol reduces risk: patient selection through eligibility criteria, dose selection from prior data, frequent monitoring per the SoA (Schedule of Activities), stopping rules, trained staff, and oversight by a DSMB (Data and Safety Monitoring Board). It then lists four participant protections: informed consent, voluntary participation, withdrawal rights and confidentiality.